**`trace.set_tracer_provider()` and the Anthropic Python SDK**

`trace.set_tracer_provider()` makes an OpenTelemetry tracer provider, the object that creates spans, global. The Anthropic Python SDK emits its spans into the global provider, so `anthropic.Anthropic()` needs no tracing arguments. Register the provider before the first call that you want traced. SDK spans were in beta as of October 13, 2026.

```python
import anthropic
from opentelemetry import trace
from opentelemetry.sdk.resources import Resource
from opentelemetry.sdk.trace import TracerProvider
from opentelemetry.sdk.trace.export import SimpleSpanProcessor
from opentelemetry.sdk.trace.export.in_memory_span_exporter import InMemorySpanExporter

provider = TracerProvider(resource=Resource.create({"service.name": "otel-cookbook"}))
memory_exporter = InMemorySpanExporter()
provider.add_span_processor(SimpleSpanProcessor(memory_exporter))
trace.set_tracer_provider(provider)

client = anthropic.Anthropic()
```